Elaboration beyond what the task needs can occur with Claude Fable 5 when nothing in the prompt steers it, especially at higher effort settings. Four examples are surveys of options the model won't pursue, lengthy root-cause explanations, heavily structured PR descriptions and comments that narrate what the next line of code does. A single short brevity instruction is as effective against them as a list that names each pattern.